`spend_limits_admin_api_writes_not_enabled` is an error code in the Claude API's beta Spend Limits API, returned with HTTP status 403. It means that the organization cannot retrieve, set or delete spend limits with an Admin API credential. The error's `details` object is `BetaSpendLimitsAdminAPIWritesNotEnabledErrorDetails`, which repeats the code in its own `error_code` field.

```
error_code: "spend_limits_admin_api_writes_not_enabled"
details: BetaSpendLimitsAdminAPIWritesNotEnabledErrorDetails
```